Processing time is the second thing that prompt caching can potentially reduce in Claude's Message Batches API; cost is the first. A batch request opts in by marking prompt content with `cache_control`. Both benefits are possibilities and not certainties, because they rely on cache hits, and hits in a batch are best-effort: the requests are handled asynchronously and concurrently.